A scope-limiting rule does not neutralize the code ownership sentence in a Claude Fable 5.2 prompt. That sentence tells the model "You are the owner and long-term maintainer of this codebase, and its design is up to you." Anthropic placed "No drive-by refactors, renames or cleanups" earlier in a prompt that also carried it, and the model still consolidated duplicated code in more than half of runs. When the code belongs to the user and should change as little as possible, omit the ownership sentence altogether.